**Single-batch and multi-batch gene selection for scvi-tools, compared**

The scvi-tools skill in Anthropic's Bio-Research plugin gives two recipes for choosing highly variable genes (HVGs) in an AnnData object, `adata`. Its data preparation reference states that scvi-tools works best with 1,500–5,000 HVGs, and both recipes ask for 2,000. They differ in what data they read, which `flavor` they pass to scanpy (`sc`), and whether they know about batches.

| | Single-batch data | Multi-batch data (recommended) |
|---|---|---|
| Object used | A copy, `adata_hvg` | `adata` itself |
| Input values | Normalized and log-transformed | Raw counts, `layer="counts"` |
| `flavor` | `"seurat"` or `"cell_ranger"` | `"seurat_v3"` |
| Batch column | Not passed | `batch_key="batch"` |

In the single-batch recipe, normalization serves HVG selection only. It happens on the copy, so the resulting annotation must be carried back to the original object.

```python
adata_hvg = adata.copy()
sc.pp.normalize_total(adata_hvg, target_sum=1e4)
sc.pp.log1p(adata_hvg)

sc.pp.highly_variable_genes(
    adata_hvg,
    n_top_genes=2000,
    flavor="seurat"  # or "cell_ranger"
)

adata.var['highly_variable'] = adata_hvg.var['highly_variable']
```

The multi-batch recipe is one call on the raw counts layer. It selects genes that are variable across batches, and `batch_key` takes the name of your batch column.

```python
sc.pp.highly_variable_genes(
    adata,
    n_top_genes=2000,
    flavor="seurat_v3",
    batch_key="batch",
    layer="counts"
)
```

Either route is followed by the same subsetting step, which keeps only the genes marked as highly variable:

```python
adata = adata[:, adata.var['highly_variable']].copy()
```